Resumable Messages affects both the content and the token of a Claude API refusal, which is a response that a safety classifier declined. With the feature on, `content` excludes the block that was interrupted. The refusal can also return a token for resuming on another model, and that token stands in for the fallback credit token, the one redeemed to avoid paying for a second cache write.